No separate installation is needed to reach Claude Academy courses and tutorials from a Cowork session. A user who has already connected Claude Academy under Customize → Connectors has it there too, and one who hasn't makes that connection one time. The reason is that connectors are shared: Claude Cowork draws on the same ones as Claude on the web and desktop, the Claude Academy connector included.